**Code review: a smoke test for a repository skill**

The script under review uses the Anthropic Python SDK and the Claude Managed Agents beta (`BETAS = ["managed-agents-2026-04-01"]`). Its session runs `claude-sonnet-5-5` on an `anthropic_cloud` environment with `anthropics/claude-cookbooks` mounted, and it has just asked for a notebook audit. The goal is to prove that the repository's `cookbook-audit` skill was used.

```python
with client.beta.sessions.events.stream(session.id, betas=BETAS) as stream:
    for ev in stream:
        if ev.type == "agent.message":
            print("".join(b.text for b in ev.content if b.type == "text"), end="")
```

**Comment 1.** The loop prints the agent's text and nothing else. Handle `agent.tool_use` to see what the agent does, and break on `session.status_idle`, which also reports the stop reason:

```python
        elif ev.type == "agent.tool_use":
            print(ev.name, ev.input.get("file_path") or ev.input.get("command"))
        elif ev.type == "session.status_idle":
            print(ev.stop_reason.type)
            break
```

**Comment 2.** The evidence of skill use is in the `read` tool calls. List the session's events afterward and keep the file paths:

```python
reads = [
    ev.input.get("file_path")
    for ev in client.beta.sessions.events.list(session.id, limit=1000, betas=BETAS)
    if ev.type == "agent.tool_use" and ev.name == "read"
]
```

A triggered skill leaves a recognizable order. The skill's `SKILL.md` is the first read of the turn. The reference and script that the skill ships come next (`style_guide.md`, `validate_notebook.py`), and after them the repository files that the work touches. That order shows the agent following the skill's procedure instead of inventing one.

**Comment 3.** Cleanup is missing. Wait for the session to be idle, then archive the session and the environment:

```python
client.beta.sessions.archive(session.id, betas=BETAS)
client.beta.environments.archive(env.id, betas=BETAS)
```